Sofia runs a university's IT help desk automation. She spent an afternoon writing password-reset instructions for the main agent, and now she suspects that the agent handled those requests just as well before. She needs a way to decide whether the instructions should stay.

The skill template in Anthropic's single agent loop kit (anthropics/single-agent-loop-kit) requires a "with and without test" before a skill ships. A skill is a set of instructions the agent loads on demand, and an eval is the scored test that covers it. The template's checklist line reads: "With and without test: score with the skill ___, without ___. If they match, delete the skill."

Sofia scores the agent with the password-reset skill and without it, and writes both numbers into the blanks. If the two scores match, the template tells her to delete the skill rather than ship it.